Before an automated reviewer is let loose on pull requests, an infrastructure engineer wants to know which shell commands it has been allowed. For the `model-check` command in the anthropics/claude-cookbooks repository, the answer sits in the front matter of `.claude/commands/model-check.md`:

```
allowed-tools: Bash(gh pr comment:*),Bash(gh pr diff:*),Bash(gh pr view:*)
```

The `allowed-tools` line names three Bash patterns, and each of them is a call to `gh`, the GitHub CLI. They cover `gh pr view`, `gh pr diff` and `gh pr comment`. The last of these matters most to the command's job, because `model-check` ends by posting its findings about Claude model names as a comment on the pull request. No other pattern appears in the list.